**Choosing a content skill for a small business**

Deciding what to promote based on sales data calls for `content-strategy`, which drafts a plan around the best sellers. Turning an already approved brief into a posting calendar, social designs, captions and email copy is the job of `canva-creator`, whose default tools are Canva, HubSpot, Shopify and Square; design generation can depend on the plan tier held in the connected tool. For a steady supply of on-brand posts in the owner's voice, each awaiting approval, there is `social-content-engine`. All three ship in Claude's Small Business plugin for Pro, Max, Ultra, Team and Enterprise plans.